`claude_proj_` and `chan_` are the two ID prefixes that tell you where to look up a project's name. A Usage and Cost Analytics API report grouped by project (beta, Claude Enterprise only) lists each claude.ai project by ID alone. For an ID that starts with `claude_proj_`, call Get Chat Project Usage. For an ID that starts with `chan_`, which marks the new projects experience, call Get Project Usage. Both endpoints belong to the Claude Enterprise Analytics API and accept the Analytics API key that requested the report.